Not wanting to clutter a busy channel, an IT administrator at a veterinary clinic group opens a direct message with `@Claude` to try out the new link to the scheduling API. The request fails with HTTP 403 and a reason starting `request blocked: federated connections work only in agent sessions`.

The test ran in the wrong kind of session. The link is a Claude Tag authorization server connection, one of the federated connections, and those work only in agent sessions, such as a Slack channel. A direct message with `@Claude` is a personal session, which runs under a person's own account, so a test there won't work. The administrator should start a new thread in a Slack channel where the connection applies and repeat the request there.